**Easy way to remember batch and fast mode rates for Claude Fable 5.2?**

Halve the standard price for batch processing, and double it for fast mode. In USD per million tokens, for both Claude Fable 5.2 and Claude Mythos 5.2:

| Option | Input | Output |
| --- | --- | --- |
| Batch processing | $4 | $20 |
| Standard | $8 | $40 |
| Fast mode | $16 | $80 |

So a fast mode token costs four times a batch token. For Claude Fable 5.2, fast mode works in Messages API requests on the Claude API, both Claude Models on Google Cloud offerings (Anthropic managed and Google managed), and Claude in Microsoft Foundry. Foundry offers it for deployments hosted on Anthropic, as `claude-fable-5-2-fast`.